A developer at a bike-rental company has already defined a coding agent and a place for it to run. Now she wants her Rust backend to kick off one run whenever a maintenance ticket arrives, and to keep a handle she can store next to the ticket.

On Claude Managed Agents, a run like this is a session. The Rust SDK exposes the Managed Agents methods under `client.beta()`, and these methods add their beta header themselves. She passes a `SessionCreateParams` value to `sessions().create` and awaits the result:

```rust
use anthropic::types::beta::sessions::SessionCreateParams;

let params = SessionCreateParams::builder()
    .agent(&agent_id)
    .environment_id(&environment_id)
    .build();
let session = client.beta().sessions().create(params).await?;
println!("{}", session.id);
```

The returned session carries an `id` field, which is the handle she saves with the ticket. Among the cloud platforms' clients, only `platforms::aws` and `platforms::google_cloud` have these methods.